# Troubleshooting chat sharing in Claude

Sharing a Claude chat creates a snapshot of the conversation that others reach by link. These entries cover common points of confusion.

**There is no "Share" button on my chat.**
The button normally sits in the upper right corner. When it isn't visible, click the three-dot menu "···" next to the chat's title and select "Share session" or "Share chat." Then click "Copy link" in the pop out to get a shareable link.

**I can't make my chat public.**
Check your plan. Team and Enterprise users can't share chats publicly, and by default they can share only with other members of their own organization.

**I'm on a Team or Enterprise plan and need to show a chat to someone outside my organization.**
Ask an admin. An admin can allow users to invite specific people from outside the organization.

**I don't remember which chats I've shared.**
Claude keeps a log. Go to Settings > Privacy, find the Your data section, and click "Manage" next to Shared chats.

**I lost a link that I copied earlier.**
The same log has it. The Shared chats modal that opens from "Manage" lists the title, the date shared and the link for each chat.

**The Shared chats modal says "No shared content found."**
This isn't an error. The modal displays that message when you have no shared chat snapshots.